**Questions new MCP contributors ask about project communication**

**Who set the rules for how the Model Context Protocol (MCP) project communicates?**
They were adopted through SEP-994, one of the project's Specification Enhancement Proposals (SEPs). The rules cover the channels, the conditions under which a channel may be private, and where decisions are recorded.

**Can those rules be changed?**
Yes, by a Process SEP.

**Does the Code of Conduct apply only on Discord?**
No. The MCP Code of Conduct governs every channel of the project, including GitHub Discussions and GitHub Issues.

**Where do I see upcoming meetings?**
Open group meetings and maintainer meetings are on the meeting calendar at meet.modelcontextprotocol.io.

**Is there one issue tracker for all of MCP?**
There is not. Each SDK repository and each project repository keeps its own tracker and has its own Discord channel.

**Why can't I find GitHub Discussions on an SDK repository?**
Most SDK and project repositories have Discussions turned off and rely on Issues. The modelcontextprotocol/modelcontextprotocol repository and the registry are the main ones that keep Discussions.

**My company builds on MCP. May I announce our product on the Contributor Discord?**
No, products and services may not be marketed on that server. Naming a vendor is acceptable only when the vendor serves as an example relevant to the specification.